A retail support bot retries every failed Claude API request in a loop. On "The block is bound to a different conversation," the retries never succeed, since the history still holds what the code changed before a thinking block.

A proper handler for this prefix check error starts with the defaults. Every request sends the beta header `anthropic-beta: thinking-binding-controls-2026-08-01` and `prefix_mismatch_behavior` set to `"error"`, which makes a failure a 400 on every model. When the error comes:

1. Switch that conversation alone to `"drop_block"` for every later request.
2. Store the choice with the conversation.
3. Send again once.
4. Log the error.

```json
{
  "thinking": {
    "type": "adaptive",
    "block_binding": {
      "prefix_mismatch_behavior": "drop_block"
    }
  }
}
```

If the same error comes back, the setting didn't reach the API. A proxy or library might have removed the header.